**Avoiding false precision on roadmap dates**

A roadmap shown to leadership or to people outside the team benefits from a format that does not imply more exact dates than the team can support. Avoiding false precision on dates is the reason the roadmap-update skill in Anthropic's Product Management plugin gives for favoring one format with those audiences. The skill regards that format as the simplest, often the most effective, and suited to most teams most of the time: Now/Next/Later, which groups work into three time horizons.